When a Claude API request doesn't specify an inference geo, the workspace's default is used, either `"global"` or `"us"`. That default has to appear among the permitted geos in `allowed_inference_geos`, so a list containing only `"us"` can't be paired with a `"global"` default. The membership rule is lifted when `allowed_inference_geos` is `"unrestricted"`. The setting is `data_residency.default_inference_geo`, sent with `POST /v1/organizations/workspaces/{workspace_id}` (Update Workspace).